**The limit of 20 simultaneous subagents**

Twenty is the default ceiling on concurrently running subagents that the Claude Agent SDK for TypeScript introduced in release 0.3.217. The number counts subagents that are running at once. A developer whose workload calls for a different ceiling can replace the default of 20, and the variable that overrides it is `CLAUDE_CODE_MAX_CONCURRENT_SUBAGENTS`.